The owner of a small bike shop wants an agent to compare parts catalogs, and the handiest browser is the one on the counter. It stays logged in to the shop's email, its supplier ordering account, and its storefront admin.

For an agent built on the SDK browser toolset, in beta in the Claude Python and TypeScript SDKs, that profile is the wrong choice unless the owner would hand those accounts to Claude. Through the toolset, Claude navigates, reads, and interacts with webpages using a driver that operates the browser. Give the driver a profile that isn't signed in to any account whose data or actions you wouldn't hand over.

Put this in place before running against anything but a throwaway browser, and write a URL policy at the same time. The SDK checks no URL when no policy exists.